**Which Claude Code mode has a conditional rule for protected paths**

Most Claude Code permission modes have one basic rule for a write to a protected path such as `.git`, but in one mode the answer varies. If the classifier model is reviewing commands while Claude plans, the write goes to that classifier. If it isn't, the user sees a prompt. Both outcomes give way in interactive terminal sessions that have bypass permissions available, where the write can be allowed. This three-way behavior belongs to `plan` mode.